**Which IAM actions map to the `/v1/agents` routes on Claude Platform on AWS?**

Five actions do, all prefixed with `aws-external-anthropic:` in a policy.

| Action | Routes it authorizes |
| --- | --- |
| `CreateAgent` | `POST /v1/agents` |
| `ListAgents` | `GET /v1/agents` |
| `GetAgent` | `GET /v1/agents/{id}`, `GET /v1/agents/{id}/versions` |
| `UpdateAgent` | `POST /v1/agents/{id}` |
| `ArchiveAgent` | `POST /v1/agents/{id}/archive` |

Reading an agent's versions falls under `GetAgent`, the same action that reads the agent itself. The three `POST` routes each have a distinct action, so the path decides which permission applies: the collection path creates, the ID path updates, and the `/archive` path archives. `GetAgent` and `ListAgents` are the read side.